Deleting or archiving resources is not something the coding agent does by calling the API directly in Anthropic's workshop on Claude Managed Agents; `python cleanup.py` exists to do it safely. The API key is protected just as firmly: it may not be printed, logged or pasted, and it stays out of prompts, events and resources. Both rules come from the notes for coding agents, the AGENTS.md file, in the "Ship Your First Managed Agent" workshop.